**Decision guide: which admin credential manages your Anthropic organization?**

Work through these questions in order when a program needs to manage an organization on Claude Platform.

**1. Do you use Claude Models on Google Cloud (Anthropic managed) or Claude Platform on AWS?** If so, authenticate with that platform's own credentials. They take the place of an Admin API key there.

**2. Where do you manage the organization?**

| Managed in | Credential | Reach |
| --- | --- | --- |
| Claude Enterprise (`claude.ai`) | Enterprise Admin API key | Whatever its scopes allow |
| Claude Console (`platform.claude.com`) | Console Admin API key, or a token with the `org:admin` scope | The whole organization |

**3. For a Claude Console organization, who or what makes the calls?**

- An automated job that has no identity provider, or a tool that accepts only a key, fits a Console Admin API key. This is a stored secret owned by the organization and tied to no individual person.
- A person at a terminal, or an automated job whose platform does have an identity provider, fits an `org:admin` token. The token is short-lived and acts as a person or a service account. Carrying only that scope, it can't call Claude.

**4. Does the task force the choice?** Two groups of tasks override the answer to question 3:

- Reading the Activity Feed of the Compliance API requires a Console Admin API key. A token can't read it.
- Managing service accounts and federation requires the `org:admin` token. Sensitive actions, such as inviting members, are also limited to tokens by default.